Sofia, a data analyst, found an open-source library on GitHub and wants to ask Claude one quick question about how it parses dates. Her GitHub account is already connected to Claude, which is required before a chat offers the option.

Claude's GitHub integration lets her attach the repository to the conversation:

1. Select **+** at the lower left of the message box.
2. Select **Add from GitHub**.
3. Search the repositories she has access to, or paste the library's repository URL.
4. Select **Add repository**. Claude places the repository's URL in her message.
5. Send the question.

Since the library isn't hers, pasting its URL is the quick route in step 3. Claude then reads the code and answers her date-parsing question with that context.